**Making an MCP App look native to Claude**

A developer who wants an interactive interface inside a Claude conversation to match its surroundings can take corner rounding, border thickness, and drop shadows from the host. MCP Apps receive these values without requesting them, because the host client supplies them as CSS custom properties. The same mechanism delivers colors and typography. Together these properties are called style variables, and the ones for corners, borders, and shadows are the radius tokens, border width tokens, and shadow tokens.